**Topic questions versus page questions**

*My manager wants every answer "backed by the live web," so I added web fetch to our `claude-opus-5-6` calls on the Messages API. That makes Claude research each topic online, right?*

No. Web fetch retrieves particular webpages and PDFs, and its trigger is a reference to a specific page. A subject alone doesn't set it off. Compare two prompts. "Summarize this article: `<url>`" identifies a document, so `claude-opus-5-6` fetches it. "What are best practices for REST API design?" is open-ended and identifies nothing to retrieve, so the model replies directly and makes no fetch. General-knowledge questions are handled the same way. When you want a certain page read, point the request at that page, for instance by including its URL in the user message.